# How to Bring a New Team onto Claude Cowork After the Pilot

These steps are for an enterprise administrator who has finished a Claude Cowork pilot and wants to repeat it with more teams. Cowork is the Claude product to which users delegate multi-step tasks and receive finished work.

1. **Choose the team.** Give priority to teams that regularly produce deliverables, meaning reports, analyses, decks, or formatted documents, and that already work in tools with connectors available in claude.ai. A connector links an app or service so that Claude can read data from it and act within it.

2. **Pick the work.** Identify 2–3 high-value workflows that the team can delegate.

3. **Appoint a local champion.** A champion is an enthusiastic adopter who helps peers get started.

4. **Grant access.** Role-based access control (RBAC) decides who can use Claude Cowork, Claude Code, and other product surfaces, through custom roles assigned to groups. Add RBAC groups progressively as teams join. A custom role applies only to users whose role is set to Custom, so confirm that value for the team's members.

5. **Enable the connectors that the team needs.** Connector access has two layers: an org-wide on/off switch, then per-group control through custom roles. Enabling a connector can reach further than the new team. Everyone on a built-in role receives it at once, as does everyone whose custom role allows it. Prepare the announcement for that whole audience before turning it on.

6. **Onboard the team.** Deliver a tailored department-level enablement session built around a real task from the team's own work.